# Decision Guide: Choosing a Workspace Role on Claude Platform

A workspace groups an organization's API usage, and a member can hold a different role in each one. This guide applies where roles are assigned in the Claude Console. On Claude Platform on AWS and on Claude Models on Google Cloud (Anthropic managed), cloud IAM controls API access and workspace roles are not assigned.

## First, check whether any assignment is needed

Organization admins already have Workspace Admin access to all workspaces. Organization billing members already have Workspace Billing access to all of them. Organization users and developers are the people who must be added, workspace by workspace.

## Match the need to the role

| The person needs to | Role |
| --- | --- |
| Use the playground and nothing else | Workspace User |
| Create and manage API keys and use the API | Workspace Developer |
| Do the same, with fewer Console actions available | Workspace Limited Developer |
| Manage workspace settings and members | Workspace Admin |
| View workspace billing information | Workspace Billing |

Workspace Billing cannot be picked by hand. It comes only from holding the organization billing role.

## Developer or Limited Developer?

Inside the Claude Console, a Workspace Limited Developer cannot open or start sessions, open memory stores, or manage deployments for Claude Managed Agents. Downloading and deleting files on the Files page are also unavailable.

Choose this role when the goal is to keep someone from coming across session content by accident. Do not choose it as a security control, because the limits stop at the Console interface. With an API key or `ant auth login`, the member has the same access as a Workspace Developer. Automation that uses the Admin API refers to the role as `workspace_restricted_developer`.